Before inference begins on a governed request, Anthropic pauses and makes a single call to the organization's verdict service. The pause lasts until an answer comes back from that service, the AI security server, or until the verdict timeout runs out. The message delivered in this call is the prompt frame of Inference hooks, recognizable by `"prompt"` in its top-level `type` field. Only Claude Enterprise organizations can use Inference hooks.